**When an MCP access token nears expiry or draws a 401**

An access token that is close to expiring, or a 401 response from the server, leads Anthropic to request a fresh token for an agent in Claude Managed Agents. The initial token is obtained on demand too, at the moment a call first needs it. The developer has no token to create, store or rotate. This behavior belongs to workload authorization grants, the beta feature configured by adding a credential of type `wag` to a vault.